**A date-valued header in the workspace role update example**

The value `2026-10-21` appears among the headers of the Claude API's example request for changing a workspace member's role. That header takes a string and is optional on `POST /v1/organizations/workspaces/{workspace_id}/members/{user_id}`, the Update Workspace Member endpoint, so a request may include it or leave it out. Its name is `anthropic-version`.

```
anthropic-version: 2026-10-21
```